Hoping to skip anything labeled experimental, the lead developer of a screenplay-feedback service checks whether some cloud provider offers Claude's "what I'm working on" lines as a finished feature. Switching providers would not change the answer.

The lines are thinking titles, short status updates streamed while Claude thinks, and they have beta status everywhere they are offered:

- Claude API
- Amazon Bedrock, including its `bedrock-runtime` endpoint
- Claude Platform on AWS
- Claude Models on Google Cloud, both Anthropic managed and Google managed
- Microsoft Foundry

On each platform the Messages API is the only API that supports them, and Managed Agents does not. The recipe is a streamed request with `thinking.display` set to `"titles"` plus the `thinking-display-titles-2026-12-01` beta header. One platform caveat matters: `bedrock-runtime` has its own model list, and Claude 4.6 and earlier models there might reject the header with a 400 error.